Out of habit, the developer at a pottery supply shop used the `install` command to drop renewed certificate files onto the server. The log for Claude's connection to the stock system has stayed silent ever since, with no success and no error. The shop runs a Docker Compose install of an MCP tunnel for Claude Enterprise.

The tunnel's proxy doesn't see a file that `mv` or `install` replaced. When one of those was used and the `mcp-proxy` log shows neither `TLS certificate reloaded` nor a failure, create both containers again, and they start with the new files.

At the next renewal, copy the new files over the old ones from the deployment directory, replacing `/path/to` with the directory that holds them:

```bash
sudo cp /path/to/tls.key data/tls.key && sudo cp /path/to/tls.crt data/tls.crt
```